**Replacing a row of yes-or-no questions**

A florist's ordering assistant, built on a Model Context Protocol (MCP) server, asks three separate true-or-false questions: red ribbon, green ribbon, blue ribbon. The freelancer who maintains it would prefer a single question where the customer picks several plain words.

`UntitledMultiSelectEnumSchema` does that. In MCP schema version 2026-07-28, it is the `elicitation/create` form schema for selecting multiple values when the options have no display titles. Its `type` is `"array"`, and its required `items` property has the form `{ type: "string"; enum: string[] }`, so the list of values sits inside `items`. It also accepts optional `title`, `description`, `minItems`, `maxItems` and `default`.

```json
{
  "type": "array",
  "minItems": 1,
  "maxItems": 2,
  "items": { "type": "string", "enum": ["Red", "Green", "Blue"] },
  "default": ["Red", "Green"]
}
```

This field asks for one or two ribbon colors, with red and green as the default.